Kwame inherits a two-person startup's Rust codebase and wants early notice if it relies on an outdated Claude model or if its sign-in tokens stop renewing. Anthropic's Rust SDK, the `anthropic` crate (public beta), reports both through `tracing`, once his program adds a subscriber or a `log` logger.

The `anthropic` log target uses `warn` for deprecated models and thinking settings, for lists that end early, and for refusal fallbacks that fail or that have no state. It uses `info` for invalid response fields that did not fail the call, and `debug` for a missing tracer provider.

The `anthropic::credentials` target handles the second worry. It logs failures to refresh a token, credentials that hide others, and unknown settings in profiles, which helps when the program seems to pick up the wrong credentials.